A price-comparison agent on Claude Opus 5.5 checks many shops through tools. After each check its code inserts "Quote prices including shipping", then strips that line out before the next request. Reuse of earlier work collapses each time.

Removing a message is a history edit, and the Claude API prompt cache misses from that point onward. A turn-scoped system message avoids the deletion. Under the beta `mid-conversation-system-clear-at-2026-08-21`, available on the same models and platforms as mid-conversation system messages, a `role: "system"` message takes a `clear_at` field:

```json
{"role": "system", "content": "Quote prices including shipping.", "clear_at": "next_user_message"}
```

The reminder renders for one turn and then stays in the transcript cleared, costing no input tokens. The agent appends a fresh copy after each `tool_result` message and leaves earlier copies untouched. Putting `cache_control` on such a message returns a 400.